**Claude's GitHub App is installed on our github.com org, so it's "connected" for Claude Tag Bundle repositories, right?**

Installation is only half of it on github.com. The GitHub organization must have Claude's GitHub App installed and must also be connected in claude.ai. On a GitHub Enterprise host the test differs: the host has to be set up in claude.ai, and the organization needs that host's GitHub App installed.

Two cases never qualify: a personal account and a suspended installation. Being connected also doesn't open every repository, because on either host the GitHub App reaches the repositories that its installation covers. These rules belong to the Claude Tag API, a beta for Claude Enterprise organizations only.